Multishot prompting (equally known as few-shot prompting) puts worked examples into a prompt so that Claude can see what the output should look like. It ranks among the most reliable ways to steer format, tone and structure on current Claude models, including Claude 4.6 and later models and Claude Haiku 4.5. Well-crafted examples improve both accuracy and consistency, and including 3–5 of them gives the best results.